**Moving a long-running agent off your own server**

Priya maintains the backend of a small bookkeeping product. Her Claude-powered assistant runs in a loop on the company's only server, and jobs that last an hour tie that machine up. She would like someone else to host the loop, but she assumes that means applying for special access.

A managed agent on Claude Platform solves the hosting problem. It is an agent loop that runs on Anthropic's infrastructure instead of her server. Priya describes the agent once, gives it an environment to work in, and starts a session, which is a single run of that agent. Anthropic runs the loop, and her application streams the events back out while the agent works.

She has nothing to apply for: managed agents are enabled by default for every API account, with no special access needed.